An operations lead at a stock illustration agency has an attorney-approved copyright complaint about copied artwork on a marketplace. He asks whether the tool that wrote it can also fill in the marketplace's web form and press send.

It cannot. The takedown skill in the ip-legal plugin of Anthropic's claude-for-legal repository is for drafting only and does not submit DMCA notices. The user submits through the service provider's designated channel, the service provider here being the marketplace that hosts the material.

The skill notes which intake path is expected, but it does not pick the provider's intake form for the user and does not auto-submit. After `/ip-legal:takedown --send` produces the draft and an attorney has reviewed it, the operations lead chooses the marketplace's channel and files the notice himself. Counter-notices drafted with `--counter` are submitted by the user in the same way.